**New to this. What happens if one of my customers goes through the Linked billing approval a second time? I assumed it just makes a fresh link.**

Not always. In Linked billing (beta), a customer "approves again" when you send them to approve your OAuth app for a user profile that already has a connection to their Claude organization. The outcome of the code exchange, where your back end trades the approval code for a connection ID and OAuth tokens, turns on two things: the scopes the current connection has and the scopes in the new approval.

Repeating `billing:attribution` gives back the existing connection ID with a new access token. Repeating `billing:attribution offline_access` returns `invalid_grant`. Only different scopes end the old connection and produce a new one.